The unified HIPAA configuration on Claude Enterprise plans makes a set of features unavailable, and no setting turns them on. The set is web fetch (including in cloud sessions), Cowork in the cloud, Dispatch, Claude Tag, Claude Code Review, Claude Security, self-hosted environments, MCP tunnels, computer use, the built-in browser, "Skip all approvals" mode, the new version of projects (beta), the plugin directory, Channels, Claude Code usage analytics, sharing artifacts outside the organization, session export, and feedback. Classic projects in chat stay covered.